When an agent in self-hosted Claude Managed Agents does something risky, such as obeying injected instructions, risk detection records the act with transcript excerpts and a risk type like **Followed a prompt injection**. Usually, though not always, the record links to a recommended fix. That might be changing a tool's permission or disabling unneeded tools on the agent, replacing a secret or moving it into a vault, or editing or removing an entry in a memory store. This one-act record is called a finding.